**I'm new to advisory work and keep finding problems in client accounts late. What sorts of issues can BlackRock Advisor Center in Claude point out?**

The listing for the BlackRock Advisor Center connector calls these issues triggers, and it gives four examples of what the connector can identify: excess cash, concentrated stock, fund concentration, and unintended exposures. You can ask about them directly in Claude. For concentration, the listing suggests "Is this portfolio too concentrated in any single stock or sector?" For cash, it suggests "Is this portfolio holding too much cash, and what if I put it to work?" The connector supplies analytics on these points, and the listing says that it does not provide investment advice.